After editing branding in the Claude Console, a developer of a ski-resort conditions chatbot comes back to find the logo in place but the homepage field not stored. She had typed the address and left the page.

The two items save differently on an OAuth app for Linked billing (beta), which lets resorts pay for Claude usage through their own Claude organization. A logo saves the moment it is uploaded. The homepage, entered on the **Appearance** tab, needs a click on **Save changes**.

If she swaps the logo later, the new file has to meet these limits:

- PNG or JPEG format
- square shape
- 256 to 2,048 pixels per side
- 2 MB at most

A 1,024 by 1,024 pixel PNG of 300 KB qualifies, while a 128-pixel icon is too small.